Three or four operating metrics share one multi-panel chart in an equity research initiation report. One panel tracks customer count or user growth, and another shows Average Revenue Per User (ARPU) or Annual Contract Value (ACV). Retention appears as customer cohort retention or net revenue retention. Unit economics appear as LTV/CAC (lifetime value over customer acquisition cost), magic number or another such metric. The initiating-coverage report template in Anthropic's anthropics/financial-services repository calls this chart the Key Operating Metrics Dashboard.